**Q: For Bedrock's InvokeModel, I hear Claude betas go in the JSON. Is it one comma-joined string like the header version?**

It's an array, with one beta name in each element. Amazon Bedrock's InvokeModel API reads Claude beta names from the request body, under the key `anthropic_beta`, and doesn't read them from a header:

```json
"anthropic_beta": ["feature1", "feature2"]
```

Note the underscore in the body key, where the header name `anthropic-beta` has a hyphen. This placement is specific to InvokeModel. If you call Claude in Amazon Bedrock through its `bedrock-mantle` endpoints, beta names go in the `anthropic-beta` header instead. On Amazon Bedrock, then, the API that you call decides where the names belong.